**Worked example: reading the log of an end-to-end RAG evaluation**

The Claude Cookbook guide "Retrieval augmented generation" (July 2, 2024) evaluates a retrieval augmented generation (RAG) pipeline on 100 questions. In the recorded run, Claude 3 Haiku wrote the answers and Claude 3.5 Sonnet graded each against a reference answer. Two lines from that run's log:

```
Evaluating End-to-End:  60%|██████ | 60/100 [06:34<04:21,  6.55s/it]
Processed 60/100 questions. Current Accuracy: 0.8167
```

The first line shows 60 questions finished in 6 minutes 34 seconds, which fits a pace of roughly 6 to 7 seconds each. The second gives running accuracy, and 0.8167 equals 49 correct answers out of 60. A rerun on current models produces different absolute values.

Three passing verdicts show what counted as correct.

- **Embedding similarity.** The reference held that Voyage embeddings are normalized to length 1, so a dot product computes their similarity and is equivalent to cosine similarity. The generated answer added a mathematical explanation and a code example, and it passed.
- **Release date.** A prompt generator tool was released on May 10, 2024, through the Developer Console. The generated answer kept the date, the tool and the location in different words, and it passed.
- **Model choice.** The question set, written for older models, described Claude 3 Sonnet as the optimal balance of intelligence and speed for high-throughput work such as sales forecasting and targeted marketing. The generated answer gave slightly more detail, and it passed.

In each case Claude 3.5 Sonnet accepted changed phrasing or extra material because the critical facts survived and none were contradicted.